Keeping the `bedrock` and `vertex` cloud clients of the Anthropic SDK for Python in step with the beta messages resource takes an assignment in each of two files:

```
src/anthropic/_cloud_clients/bedrock/_beta_messages.py
src/anthropic/_cloud_clients/vertex/_beta_messages.py
```

Whenever `Messages` or `AsyncMessages` in `src/anthropic/resources/beta/messages/messages.py` gains a public method, a missing assignment in one of them is an Important finding, unless that platform does not serve the endpoint. The rule appears under "This repository's own rules" in REVIEW.md of anthropics/anthropic-sdk-python.